Two files with nearly the same name sit side by side in a folder, and a newly licensed advisor worries about attaching the wrong one to a message for a prospective client. The prospect-intake skill in Anthropic's Claude for Financial Advisors plugin addresses that mistake directly. Once `/compliance` has reviewed the two prospect-facing documents, the Prospect Summary (A) and the What-to-Expect Memo (C), those labels mean the reviewed redrafts. When Claude hands the documents back, lists them for attaching or offers to send them, the skill tells it to name `prospect-summary-compliance-redraft.md` and `what-to-expect-compliance-redraft.md`, never the original drafts. If Claude shows the advisor a list of files, it is to say which one goes to the prospect. The skill gives its reason: an undifferentiated list of original and redraft is how the pre-compliance draft gets sent by mistake.